**Q: Isn't the strongest demand letter the one that throws in every argument at full force? I'd expect the claude-for-legal drafting skill to work that way.**

The demand-draft skill in the claude-for-legal litigation-legal plugin takes the opposite view. It says that a demand letter that over-asserts gets a response that catalogs every overreach, shifts leverage and burns the next round. In its words, "The strongest demand letter is the one that concedes what's weak so the counterparty can't." Consistent with that view, the skill tells Claude to flag weak claims or theories for the sender when the law or the record is against a point, and not to present them as solid.